**`remove_to_redeem` and two other request fixes**

`remove_to_redeem` names the fields to delete when a fallback credit (beta) retry on Claude Platform reports the reason `variant_fields_present`, which means the fallback model doesn't accept some settings. Two other reasons also point at the retry's content. `body_mismatch` says that a field, a message or a beta differs from the refused request: restore it, or leave out the assistant message that was added. `continuation_only` says that server tools ran and the retry didn't continue the response: add the refused `content`. All three fixes redeem the credit only within 5 minutes of the refusal.